Working on a single contact within a Zoom outbound campaign contact list involves scopes named for contacts, per the classic OAuth scopes reference in the Zoom plugin of anthropics/knowledge-work-plugins. Creating, updating or removing that contact is covered by `contact_center_outbound_campaign_contacts:write:admin`. The APIs Get a campaign contact list's contact and List campaign contact list contacts are covered by `contact_center_outbound_campaign_contacts:read:admin`.